A product manager at a furniture brand has three requests for the design assistant. Customers should see what it has learned about their taste, those notes should be copied into the company database, and a staff member should be able to fix a note when the assistant records "oak" as "walnut".

API access to a memory store in Claude Managed Agents covers all three. A memory store is a container of text files that the agent writes during sessions, and the application can read, edit or delete those documents through the API. Reading supports a "What we know about you" page and a sync into the company's own database. Editing lets a human reviewer correct the agent's mistake. In the Python SDK, the read starts here:

```python
page = client.beta.memory_stores.memories.list(store.id, view="full")
```

In production there is typically one store per end user. The feature is in public beta, and the API may change before general availability.